**Lead with the wait that users feel**

In production, a person using a Claude-powered app experiences an actual delay, and 2 s feels very different from 20 s. A percentage improvement reads the same at either scale, so it cannot tell the app owner which situation they are in. An eval report therefore states the measured value, for example "19.8 s/turn", and only then adds the relative change, such as "33% faster than baseline".